Terraform 1.10 is too old for managing Claude Platform resources as code, since the minimum version is 1.11. A recent enough Terraform is only one part of the setup: the `ant` CLI has to be available too. When the goal is to create Managed Agents resources such as agents and environments, your organization must also have access to Claude Managed Agents. These are the prerequisites of the Anthropic Terraform provider, which is in beta.